**Why `events/*` commands fail in `mcpdo`**

An events command in the experimental `mcpdo` client (part of the MCP Inspector package) can fail before any request leaves the machine. There are two causes. One is a legacy connection, since `io.modelcontextprotocol/events` exists only for protocol version 2026-07-28 and later. The other is a server that does not advertise that extension. For the first cause, connecting in the modern era is the remedy, either through `protocolEra: "modern"` in the catalog entry or with a flag:

```bash
mcpdo connect my-server --era modern
```

In both situations the error is named `events_unsupported`.